**Break-even calculation: when a cache write pays off on Claude Opus 4.7**

Prompt caching charges one price to write prompt content into a cache and another to read it back. Suppose several requests to Claude Opus 4.7 share 400k tokens of codebase context. Assume the first request writes the cache and each later one reads it. Output cost is left out.

Claude Opus 4.7 charges $5 per million tokens (MTok) for base input, $6.25 for a 5-minute cache write, $10 for a 1-hour cache write and $0.50 for a cache read. For 0.4 MTok, those rates give $2.00, $2.50, $4.00 and $0.20.

| Requests | No cache | 5-minute write | 1-hour write |
| :-- | :-- | :-- | :-- |
| 1 | $2.00 | $2.50 | $4.00 |
| 2 | $4.00 | $2.70 | $4.20 |
| 3 | $6.00 | $2.90 | $4.40 |

A write that is never read costs more than sending the text uncached. The 5-minute write comes out ahead after one read, and the 1-hour write after two.

The table must be rebuilt for any other model, because the read rate varies. It is 10% of base input on Claude Opus 4.7, but eight models are lower: 5% on Claude Sonnet 5.5, Claude Sonnet 5.6, Claude Opus 5.5 and Claude Opus 5.6, and 2.5% on Claude Mythos 5.1, Claude Mythos 5.2, Claude Fable 5.1 and Claude Fable 5.2.

Take Claude Opus 5.6. Its base rates are $4 input and $20 output per MTok, against $5 and $25 on Claude Opus 4.7. A read is 5% of $4, or $0.20 / MTok, so the 400k tokens cost $0.08 to read. The context fits equally well, since Claude Opus 5.6 keeps the 1M window and 128K max output while moving the reliable knowledge cutoff from January to October 2026.